`ClaudeRunnerSessionStartHookErrors` is a warning-severity sample Prometheus alert that detects failing SessionStart hooks on Claude Code self-hosted runners. Runners execute cloud sessions on your hosts in a self-hosted environment, which is in public beta on Team and Enterprise plans. The alert fires when hook errors in a namespace increase by more than 3 over 10 minutes and stay that way for 5 minutes. Tune the threshold for your fleet.

```yaml
- alert: ClaudeRunnerSessionStartHookErrors
  expr: sum by (namespace) (increase(claude_code_self_hosted_runner_session_start_hook_errors_total[10m])) > 3
  for: 5m
  labels: {severity: warning}
  annotations:
    summary: "SessionStart hooks are failing"
```